**Scope of `httpProxyPort` and `socksProxyPort`**

`sandbox.network.httpProxyPort` and `sandbox.network.socksProxyPort`, the Claude Code keys that point the sandbox at your own proxies, are accepted in any settings file, with limits. When `allowManagedDomainsOnly` is set, only managed settings (the ones your organization deploys) can set them. Otherwise, put them in user or managed settings, since Claude Code ignores them in project and local settings in any of these cases:

- `allowUnsandboxedCommands` is `false` in managed settings, or in `--settings` unless managed settings set it to `true`.
- `strictAllowlist` is on.
- Managed settings or `--settings` deny a domain.